Entries in anthropics/claude-code-playground, the Anthropic DevRel team's GitHub collection of Claude Code setups, skills and demos, are provided as-is. They come with no support and no guarantee that they still work. The DevRel team does maintain the repository, but its README warns that examples may break as Claude Code, the Claude API and the models change.